`new Response(stream.toReadableStream())` is what a TypeScript server handler returns to pass a Claude message stream on to a browser. The SDK does the relaying, so the server needs no wire format of its own. The relay is unfiltered: all events go through, thinking and tool calls among them. If users should not see those, send only the text instead.

```typescript
const stream = client.messages.stream({
  model: "claude-opus-5-6",
  max_tokens: 64000,
  messages: [{ role: "user", content: "Write a story" }],
});

return new Response(stream.toReadableStream());
```